A developer whose Windows application compiles and authenticates but still cannot get into a Zoom meeting needs a way to recognize that the join step is what broke. Either of two signs points there: the text "Join meeting failed: [error code]" appears, or the meeting status callback, `onMeetingStatusChanged()`, arrives carrying `MEETING_STATUS_FAILED`. Both are given as the symptoms of "Meeting Join Fails" in the Windows Meeting SDK troubleshooting guide that ships with the Zoom plugin in the anthropics/knowledge-work-plugins repository.